Dash is a plugin in the Claude marketplace for searching and browsing documentation from Dash, the macOS API documentation browser. The plugin and the macOS app share the same name. With the plugin, the user's own Dash documentation library becomes accessible directly from Claude, so the documentation kept in Dash can be reached from inside Claude.